A machine shop's quoting plugin keeps failing to publish, and the developer prints the archive listing to find out why:

```text
bin/estimate
../shared/rates.md
specs+drawings/flange.md
notes.md
Notes.md
```

Each line touches a path rule of the Claude Enterprise Plugins API, which refuses such uploads with `400`. Nothing may live under a top-level `bin/` directory, so `estimate` moves to another directory. Paths must be relative and free of `..`, so `rates.md` gets copied into the plugin. Only letters, digits, spaces, and `_ . - / ( ) ,` are allowed, which rules out the plus sign; `specs-drawings/` works. Finally, two paths may not differ only in letter case, Unicode normalization, or trailing dots and spaces, so the last two files must be merged or one renamed.